# The five fields of the Tunnel OAuth configuration

In Claude Enterprise, an MCP tunnel lets Claude reach servers on a private network through tunnel hostnames, which accept connections only from Claude. When the OAuth authorization server behind an MCP server is private or blocks Anthropic's outbound IP addresses, a connector setting called **Tunnel OAuth configuration** can hold the sign-in URLs. It has five fields: **Issuer**, **Authorization endpoint**, **Token endpoint**, **Registration endpoint (optional)** and **Requested scopes**. Whatever hostname a field uses, the path of each endpoint, `/oauth/token` for instance, is copied without alteration from the authorization server's metadata.

The URL fields differ by who uses them. **Issuer** is an identifier that Claude compares during validation and never connects to. It is the `https://` issuer value that appears in the server's metadata and tokens, so an internal name such as `https://sso.example.corp:8443` is acceptable.

**Authorization endpoint** is opened by the member's browser. It is the `https://` sign-in URL, either public or on the corporate network, written with the host and port that browsers use, as in `https://sso.example.corp/authorize`. A URL under `tunnel.anthropic.com` is not allowed here.

**Token endpoint** is called by Claude, so it uses the tunnel hostname of the authorization server's route. With a route named `auth`, an example is `https://auth.abc123.tunnel.anthropic.com/oauth/token`. **Registration endpoint (optional)** is built the same way, for example `https://auth.abc123.tunnel.anthropic.com/oauth/register`. Dynamic client registration requires it, and it has to be left empty when you use your own OAuth client.